**Placing the timing and advice blocks in a system prompt**

The timing block and the advice-handling block are two passages Anthropic suggests for coding executors that use Claude's beta advisor tool (`advisor_20260301`). They go at the front of the executor model's system prompt, ahead of any other sentence mentioning the advisor, with the advice-handling block directly after the timing block. They target consistent timing and around two to three advisor calls per task. They exist because an unsteered executor tends to under-call the advisor in some domains, particularly coding.